**I heard the small business add-on for Claude is one-size-fits-all. Can I adapt it to how my shop works?**

You can. The add-on you mean is the Claude for Small Business plugin, which a business installs and can then customize so that it is tailored to that business. Customizing is part of the setup path that Claude Academy teaches: its resource "How to install and use the Claude for Small Business plugin" has you install the plugin, look at what it contains, customize it for your business, and run a first task.